**Measuring a Skill's progress round by round**

Run the evaluations, compare, refine: that loop needs something to compare against. Before writing an Agent Skill's instructions, the author measures Claude's performance with no Skill present. The instructions that follow stay minimal, containing just what closes the gaps found earlier and gets the evaluations to pass. The no-Skill measurement used in every comparison is called the baseline, and the method as a whole is evaluation-driven development.